**Scaling self-hosted Claude Managed Agents from one replica to three on PostgreSQL. Is the pool limit shared among them, and will streamed events lag?**

The limit is per server. `store.pool_max_conns` caps the connections that one server's pool opens, with a default of `24` and a minimum of `4`. Three servers at the default could therefore open up to 72 pool connections in total.

Lag across servers is governed by `store.event_poll_interval`, `25ms` by default. At that interval, each server asks the database for the latest events in the sessions that its clients are streaming. An event recorded by a different server waits at most about one interval before reaching the stream. Both settings apply only with `store.backend: postgres`. The defaults, written out:

```yaml
store:
  pool_max_conns: 24
  event_poll_interval: 25ms
```